Hearts are part of a Claude data export. Each heart entry shows when the user gave it and, if the artifact is still public, the link to that artifact. The export also contains the user's Claude profile and a list of the artifacts that they added, or asked to add, to their profile or to Explore.